Lukas maintains developer tooling and often switches between Claude Code builds and config directories. He remembers that his first browser setup opened a tab asking him to connect the extension. After today's switch no tab appears, and he wonders whether something broke.

The missing tab is expected. Claude Code's Chrome integration installs a native messaging host configuration file, which Chrome reads on startup, the first time the integration is enabled. The browser tab that prompts a user to connect the Claude in Chrome extension opens only on that first install. A later session may rewrite the file, for example after a change of build or config directory, and Claude Code doesn't reopen the tab then.

Lukas has no reason to wait for it. If the extension isn't detected after his switch, he runs `/chrome` and selects "Reconnect extension", then restarts Claude Code and Chrome if the issue persists.